A startup's only lawyer uploads two sets of contract files. The first is titled "Amendment No. 1" and "Second Amendment". The second is named "agreement-final.pdf", "agreement-v2.pdf" and "agreement-markup.pdf". He wonders whether Claude will stop to ask about sequence.

For direct uploads, the amendment-history skill in the commercial-legal plugin of Anthropic's claude-for-legal repository tells Claude to infer the order from titles, such as "Addendum A", or from dates in the filename or document header, and to proceed without asking. That covers the first set. Confirmation is requested only in three cases: the filenames give no indication of sequence, dates are absent from both filenames and document headers, or two documents appear to be the same amendment version. The second set's names are the skill's own examples of the first case, so there Claude asks him to confirm.